Software that supervises Claude Managed Agents sessions has to tell a declined turn from other turns. When a safety classifier declines, the agent's turn ends and the session goes idle, so the evidence sits on the idle event. Look at the type of its `stop_reason` and the type of its `stop_details`; finding `refusal` in one of them is enough to treat the turn as a refusal.